**Unlocking the Inference hooks settings page without starting inspection**

Getting access to the settings for Inference hooks, the Claude Enterprise feature that sends prompts and tool calls to an AI security server for verdicts, never triggers checks by itself. The control that grants access always resets **Enforce verdicts** to off, even where enforcement had been active earlier, and inspection resumes only after **Enforce verdicts** is re-enabled. In claude.ai, the path is **Organization settings**, then **Data and privacy**, then the **Inference hooks** section, and the control is labeled **Allow for your organization**.